**Can I skip the Advanced options panel?**

*On the Configure key screen in AWS KMS, I checked key type and usage and was about to hit Next. The key is for encrypting a Claude Platform on AWS workspace. Anything under Advanced options that matters?*

Two of the four required settings are in there. A key for customer-managed encryption keys (CMEK) on Claude Platform on AWS needs these selections in the **Configure key** step:

- **Key type:** Symmetric
- **Key usage:** Encrypt and decrypt
- **Advanced options > Key material origin:** KMS
- **Advanced options > Regionality:** Single-Region key

Check all four before clicking **Next**. A wrong Regionality choice shows up later: Anthropic rejects multi-Region keys when you add the key's ARN in the Claude Console.